The `computer_toolset_20260801` toolset is what a Messages API request declares to use computer use with Claude Opus 5.6. Declaring an earlier tool version in its place can return a 400 error. For some migrations the new name is only part of the work: code coming from Claude Opus 5, 4.8, 4.7, 4.6, 4.5 or 4.1, or from Claude Sonnet 5, also has to change its agent loop to work with this toolset.